Some names removed in the `anthropic` Python SDK 1.x have a successor and others have none. The prompt constants `anthropic.HUMAN_PROMPT` and `anthropic.AI_PROMPT` fall in the second group. The transport and proxy names fall in the first, and their successors come from `httpx2`, the maintained fork of `httpx`. References to `anthropic.ProxiesTypes` or `anthropic._types.ProxiesDict` become `httpx2.Proxy`. For transports, `anthropic.Transport` becomes `httpx2.BaseTransport`, and the async `anthropic._types.AsyncTransport` becomes `httpx2.AsyncBaseTransport`.